**I remember a cap of 20 on an agent's tools. We have 60 custom ones. Are we stuck?**

You're fine, because the 20 belongs to a different field. On a Claude Managed Agents agent, `tools` allows up to 256 entries, and that one array covers three kinds: the pre-built toolset `agent_toolset_20260401`, MCP tools of type `mcp_toolset`, and custom client-side tools like your 60.

The limit of 20 applies to `mcp_servers`, the array of MCP server connections that bring in standardized third-party capabilities such as GitHub or Asana. Each of those connections needs a unique name within the agent. Both arrays are optional fields of `agents.create()`.